**Preserved thinking and support for mid-conversation system messages**

Preserved thinking is the Claude behavior under which changing the system prompt, tools, or an earlier message can invalidate the thinking that follows. Every model with preserved thinking also accepts mid-conversation system messages, which are `role: "system"` messages added inside `messages`. That statement holds on the platforms that accept such messages, so platform support is a separate condition to check. Switching a conversation to a model outside the supported list means system messages aren't available on that model.